**Budget-based extended thinking and its two numeric rules**

Budget-based extended thinking is the form used by older Claude models, those that predate Opus 4.6 and Sonnet 4.6. A Messages API request turns it on with `"type": "enabled"` and `"budget_tokens": N` inside the `thinking` object. N may not be lower than 1024, and it must be strictly smaller than `max_tokens`. The fragment below uses the smallest permitted budget.

```json
"max_tokens": 16000,
"thinking": {"type": "enabled", "budget_tokens": 1024}
```